# A note to a new teammate on failed Claude calls in Rust

Welcome aboard. Our backend talks to the Claude API through the Anthropic Rust SDK, which is still in beta, and this note covers what happens when a call goes wrong.

Every failed call gives you a `CallError`. Two variants matter most in our code. `CallError::Api` means that the API itself answered with an error, and its `kind()` tells you which one; comparing it with `ApiErrorKind::RateLimit` spots a rate limit. `CallError::Decode` means that a response arrived but didn't match the type that the SDK expected.

```rust
match client.messages().create(params).await {
    Ok(message) => println!("{}", message.text()),
    Err(CallError::Api(error)) if error.kind() == ApiErrorKind::RateLimit => {
        eprintln!("Rate limited: {error}");
    }
    Err(CallError::Decode(error)) => {
        eprintln!("{error}");
        if let Some(message) = error.unvalidated::<Message>() {
            println!("{}", message.id()?);
        }
    }
    Err(error) => return Err(error.into()),
}
```

A decode failure doesn't lose the response. `unvalidated()` on the error lets you read it field by field, which is how the second error arm recovers the message ID.

Before you add a retry loop of your own, know that the SDK has one. By default it retries up to two times, making three attempts in total, for connection errors, timeouts, 408, 409, 429 and 5xx errors. The server can overrule the status: when a response carries `x-should-retry` set to `true` or `false`, the SDK obeys that header. The pause between attempts comes from `retry-after`, or from a short exponential backoff.

One exception is easy to miss. Some create methods, `client.messages().batches().create()` among them, retry only after a 429 or when the SDK can't connect, so that a repeat doesn't produce a duplicate resource.